A release is due in an hour, and Fatima needs both her tests and her comments checked. On another branch, she would rather learn about test gaps before anyone judges the code's quality. Can she control the order of the checks?

With the PR Review Toolkit plugin (`pr-review-toolkit`) from Anthropic's `claude-plugins-official` repository, she can request several review agents in parallel or sequentially. The README describes parallel runs as faster and gives this request:

```
"Run pr-test-analyzer and comment-analyzer in parallel"
```

Sequential runs are for cases where one review informs the other. The README's example is:

```
"First review test coverage, then check code quality"
```

Her rushed release suits the parallel form. The second branch suits the sequential form, because there she wants the coverage findings in hand before the quality check.